**The two downtime rankings of `daily-production-report`**

The `daily-production-report` skill, from the Claude for Manufacturing plugin, builds its downtime log in step 4 and ranks it two ways: by total minutes and by frequency. Both rankings are always shown. The skill's reasoning is that the two orderings describe different problems, and that a single ranking hides whichever one it does not sort by. It adds that chronic small stoppages are usually more fixable than one long outage of equal total length.